A high school counselor needs a questionnaire about students' interest in after-school clubs. She expects to draft it, split it across a few screens, reword items after the principal reads it, drop weak ones and shuffle the order. She wonders whether Claude can handle that whole editing cycle.

The SurveyMonkey plugin for Claude, listed in the Claude marketplace, includes eight tools for building and editing surveys. For planning and the survey as a whole there are `generate_survey_plan`, `create_survey` and `update_survey`. For structure and content there are `add_page` and `add_question`. For revisions there are `edit_question`, `delete_question` and `reorder_questions`. Her tasks line up with those names: the principal's rewording matches `edit_question`, removing a weak item matches `delete_question`, and changing the sequence matches `reorder_questions`. The plugin's listing says users can build surveys in SurveyMonkey "right from Claude," and it offers an "Add to Claude" link.